`BetaTextDelta`, `BetaInputJSONDelta` and `BetaCitationsDelta` are three of the content block delta types in the Claude API's beta Messages API. Each pairs a `type` value with one other field. `BetaTextDelta` carries a string in `text`, `BetaInputJSONDelta` carries a string in `partial_json`, and `BetaCitationsDelta` carries a `citation`.

```
BetaTextDelta
  type: "text_delta"
  text: string

BetaInputJSONDelta
  type: "input_json_delta"
  partial_json: string

BetaCitationsDelta
  type: "citations_delta"
  citation
```